Message merging in the Claude Messages API joins consecutive `user` messages, so two in a row are treated as one. The behavior affects async tools, where a call first answered with `status: "running"` can later receive another `tool_result`, known as a late result. When the API checks that a late result comes ahead of text, images and other content, it looks at the merged message. A status line sent as its own `user` message just before the late result therefore counts as content in front of it, and the request fails with the 400 error `` `tool_result` blocks must come before other content ``.